Kristy Crabtree, the International Rescue Committee's (IRC) Global Lead of Technology for Programs, linked the value of data to funding pressure in a Q&A with Anthropic about the IRC's use of Claude for health dashboards in Burkina Faso. She said everybody wants the whole humanitarian industry to do more with less. With funding so tight everywhere, she called the ability to be more flexible and more responsive to community needs "huge." In her view, data allows the IRC to make that decision rather than rely on a gut feeling.